**Q: I granted our service the Safety Case IAM actions on AWS. Is that everything, and will it see only one workspace?**

No on both counts. On Claude Platform on AWS, the IAM principal that calls the beta Safety Cases API needs two sets of actions: the IAM actions for Safety Cases, and the two AWS STS actions that every caller needs. The Compliance API must also be turned on.

The Safety Case actions cover every workspace, so a principal that holds them isn't confined to one team's workspace. Limit who gets them. Once the policy is in place, list your Safety Cases; a 200 response confirms that you can list them, even when the list is empty.